A sales manager, Grace, has read too many call summaries that she couldn't check against what was actually said. She wants to know what Claude records when her reps log a meeting, and what backs it up.

When logging a call, the call-prep skill in the Common Room plugin has Claude pull out what happened from the transcript, recording or seller's notes, with a quote or timestamp for each item. It extracts:

- the meeting type
- each attendee's role, only when the transcript, recording or notes show it
- product feedback and feature requests
- objections
- commitments, with owners and dates
- the next meeting, if one was booked

If a customer promised to send something by a given date, Grace would see the commitment, its owner, its date and the quote or timestamp that supports it.